**Can Claude Fable 5.2 use an Opus model as its advisor? I assumed any pairing was allowed.**

It can't. The advisor tool involves two roles, an executor and an advisor, and these models restricted the second role. From their November 9, 2026 launch, Claude Fable 5.2 and Claude Mythos 5.2 acting as executors accepted only Claude Fable 5.2 (`claude-fable-5-2`) or Claude Mythos 5.2 (`claude-mythos-5-2`) as the advisor. Any other advisor, Opus models and Claude Fable 5.1 included, returned a 400 error.

Anthropic flagged this as a breaking change from Claude Fable 5.1, so update the advisor when you update the executor. Claude Mythos 5.2 was open only to organizations verified through Anthropic's verification programs, which left Claude Fable 5.2 as the advisor for everyone else.